Six months into building a logistics app, Hana is watching her savings shrink. She does not know if she should look for investors now, how large an amount to seek, or where early individual backers are found.

The SuperMe plugin, listed in the Claude marketplace on claude.com, includes a skill called `fundraise`. Its listing says the skill is meant for when the user asks whether, when or how to raise money, and Hana's worries touch both timing and method. The description covers even casual questions, and it gives four examples: "should I raise now or wait", "how much should we raise at seed", "SAFE or priced round" and "how do I find angels".

To put her questions, Hana can open claude.com/marketplace/plugins/superme, select "Add to Claude", and ask in her own words. Three of the four examples already match what she wants to know about timing, amount and finding backers.